**Q: Bash code execution output block in the Claude beta Messages API: what fields?**

Two fields: `type` and `file_id`. In the Claude platform's beta Messages API, the object `BetaBashCodeExecutionOutputBlock` has a `type` of `"bash_code_execution_output"`, which is also that field's default, and a `file_id` that is a string. Its parameter counterpart, `BetaBashCodeExecutionOutputBlockParam`, carries the same pair: `type: "bash_code_execution_output"` and a string `file_id`. Either object therefore has this shape, with a placeholder standing in for the file ID:

```json
{
  "type": "bash_code_execution_output",
  "file_id": "<file_id>"
}
```